A product owner at a logistics software firm pastes the same request into Claude each time an idea is approved, asking for a spec, and wonders how far this can be automated. Anthropic's AI-native SDLC playbook lays out a progression. The prompt points at `intent.md` (the proto-spec of the idea), names the constraints, and demands flagged concerns. Run it by hand at first, then codify it as an organization-level slash command. After that, make acceptance of `intent.md` in its shared, version-controlled home the trigger. A non-interactive job fires on the merge, runs the pass with the organization's skills (its encoded policies) loaded, and commits `spec.md` as a pull request. The CI/CD play in Stage 5: Deploy covers the plumbing. From that point the product owner's first involvement is the review.